A veterinary-scheduling vendor moved its reminder writer to Claude Models on Google Cloud (Anthropic managed). Its old script for flagged messages looked for an API key ID to name the sender, and on the new platform that lookup finds nothing.

The sender has a different shape there. A message read through the beta Safety Cases API, which returns the flagged messages listed in a Safety Case from Anthropic, gives an `actor` of type `federated_actor` that names the Google Cloud caller. Two fields carry the detail: `subject` is the caller's identifier, and `provider.project_number` is the number of the project.

The script can map `provider.project_number` to the team that owns the project and record `subject` next to it. It should allow for a `null` `actor`, returned when Anthropic recorded no sender, and rely on the vendor's own logs to find the prompt's author.